**Q: I'm brand new to this. I have an Anthropic API key and I want to read the events from my Managed Agents session at api.anthropic.com. Where does the key go in the request? Is it a query parameter?**

It goes in a header. For List Events (`GET /v1/sessions/{session_id}/events`) in the Claude Managed Agents beta, send the key to `api.anthropic.com` as a bearer token, meaning the word `Bearer`, a space and then the key, in the `Authorization` header:

```bash
curl https://api.anthropic.com/v1/sessions/$SESSION_ID/events \
    -H 'anthropic-version: 2026-10-21' \
    -H 'anthropic-beta: managed-agents-2026-04-01' \
    -H "Authorization: Bearer $ANTHROPIC_API_KEY"
```

That form applies to the Claude API. The same request on Claude Platform on AWS is signed with AWS SigV4, and on Google Cloud (Anthropic managed) the bearer token is a Google access token.